A business that wants to know which companies come to its website, and whether those visitors resemble its ideal customer, is the audience for one connector in the Claude marketplace on claude.com. According to the listing, the product reveals the visiting companies and how closely they match that ideal. The connector is Leadfeeder, and its tagline reads "Find, enrich, and act on the companies on your site".